**Q: I'm new to Salesforce and I assumed a Contact stores its address in the same billing fields an Account uses. Is that right?**

No. In the reference file for the `salesforce-api` skill (salesforce plugin, `anthropics/claude-tag-plugins` repository), the address fields listed for `Contact` are the mailing ones, written in shorthand as `MailingCity/State/Country`. The billing fields, `BillingCity/State/Country`, appear under `Account`. The rest of the common `Contact` list is `FirstName`, `LastName`, `Email`, `Phone`, `Title`, `AccountId` and `OwnerId`. `AccountId` is a standard lookup field, so SOQL, Salesforce's query language, can reach the parent account by dropping the `Id` suffix:

```
SELECT FirstName, LastName, Email, Title, Account.Name
FROM Contact
```